A game studio lets its producers ask Claude about build status through an internal MCP server. The studio's platform engineer keeps a hand-written note of which tunnel software is deployed, and she can't tell how it compares with what Anthropic has published. She wants to record exactly what runs before she upgrades.

For Claude Enterprise MCP tunnels, Anthropic lists releases with their versions and digests. The Releases reference is at https://platform.claude.com/docs/en/agents-and-tools/mcp-tunnels/claude-enterprise/releases. She can compare the studio's tunnel stack, the software that runs on its pods or hosts, against that list, and copy the version and digest of the release that she picks into her deployment records.

The upgrade itself is covered elsewhere. The Migration guide, at https://platform.claude.com/docs/en/agents-and-tools/mcp-tunnels/claude-enterprise/migration, explains how to upgrade a release or leave research preview.